**Q: My Claude Code HTTP hook sends `Bearer` with no token after it. The variable is definitely exported. What's wrong?**

Check whether the variable is listed in the hook's `allowedEnvVars` array. Header values in HTTP hooks (`type: "http"`) support environment variable interpolation, written as either `$VAR_NAME` or `${VAR_NAME}`. Exporting the variable isn't sufficient, because Claude Code resolves only the variables named in `allowedEnvVars`. Every other `$VAR` reference remains empty.

A working hook pairs the header with the list:

```json
{
  "type": "http",
  "url": "https://hooks.example.com/tool-use",
  "headers": {
    "Authorization": "Bearer $MY_TOKEN"
  },
  "allowedEnvVars": ["MY_TOKEN"]
}
```